**From Blueprint to Starting Point: Anthropic's Two Articles on the AI-Native SDLC**

A software development lifecycle (SDLC) is the sequence of stages that software passes through. Anthropic's AI-native SDLC playbook divides it into six: plan, design, build, test, deploy and maintain. The playbook lays out a blueprint for an enterprise lifecycle in which every one of those stages is fully enabled by AI, with the goal that acceleration at one stage isn't bottlenecked by another. It drew on Anthropic's own experience and on its work with large, regulated enterprises, and governance and auditability were essential components of each step.

On December 17, 2026, Anthropic published a follow-up on Claude.com, "The path to an AI-native SDLC: where and how to start", by Louis Claxton, Reshmi Krishna and Bernard Park. The follow-up called the playbook the most popular article on Claude.com and gave two reasons for expanding on it. Anthropic had worked with more teams that differed in maturity, tech debt, budget and organizational structure. It had also launched Claude Ship and made significant updates to Claude Security.

The two articles serve different purposes. The authors said the playbook and the free Claude Academy course remain the best place to understand the final state. The newer article answers the question "how do we get started?" It does so with a set of prerequisites and three steps: agree on targets, find the biggest bottleneck, and fix it with one team.

Behind those steps is the authors' argument that speeding up a single stage isn't enough. AI-assisted coding gets more work moving, but that work backs up at code review and release evidence. They advise against changing everything at once. A team should find the stage where work waits the longest, fix it with one team, and then move to the next one.